**Q: I keep seeing different `mcp-client-...` dates in people's code. I call the Claude API directly. Is only one of them valid?**

Three are. The MCP connector is a beta feature, so a Messages API request that uses it to reach a remote Model Context Protocol server needs a beta header, and on the Claude API any one of these qualifies:

- `mcp-client-2026-11-21`
- `mcp-client-2026-09-15`
- `mcp-client-2025-11-20`

Claude Models on Google Cloud (Anthropic managed) takes the same three. A fourth date you may run into, `mcp-client-2025-04-04`, marks the deprecated version. The list of three doesn't hold everywhere: Claude Platform on AWS and Microsoft Foundry list only `mcp-client-2026-11-21` and `mcp-client-2025-11-20`.